A week of Claude Code metrics can't be fetched for an organization by naming one date, because each request covers exactly one UTC day, and data may lag by as much as 1 hour for consistency. The day is chosen with a mandatory YYYY-MM-DD value, for example `2025-09-08`, passed in the `starting_at` parameter of the Claude Code Analytics API.